**Q: I'm new to this and forked Claude for Financial Advisors to add my own workflow. Where does the file go, and what has to be at the top of it?**

Workflows in Anthropic's Claude for Financial Advisors plugin are called skills, and each one lives at `skills/<skill-name>/SKILL.md`. Start the file with the same frontmatter the existing skills use, which has two fields: `name` and `description`. Keep the description short, because it is the trigger signal for the skill. Supporting material has two possible homes inside the skill's own folder:

```
skills/<skill-name>/SKILL.md
skills/<skill-name>/templates/
skills/<skill-name>/references/
```

Before pushing, confirm that every relative path your `SKILL.md` references exists.